Intersecting bounding boxes and entry boxes that are too small for their font size should be caught before any text is added to a non-fillable PDF form. The pdf skill's FORMS.md, in anthropics/skills, therefore ends both of its coordinate methods with the same check, whether positions came from the PDF structure (Approach A) or from visual estimation (Approach B). Claude is told to correct whatever errors turn up and only then fill the form. The check is the command `python scripts/check_bounding_boxes.py fields.json`.